# Troubleshooting: a Claude Code marketplace plugin is still on its old version

**Symptom.** A newer version of a plugin exists in its marketplace, but your Claude Code session behaves as though nothing changed. Work through these checks on auto-update, the background pass that refreshes marketplaces and updates installed plugins.

1. **The pass may not have run yet.** In an interactive session it begins only after your first message, and then only after a random wait that can last up to ten minutes.

2. **The files may be updated but not loaded.** The pass changes plugins on disk. Run `/reload-plugins` to load the new versions now; otherwise they load by your next start of Claude Code.

3. **An environment variable may have disabled it.** Look for `DISABLE_UPDATES=1`, `DISABLE_AUTOUPDATER=1`, or `CLAUDE_CODE_DISABLE_NONESSENTIAL_TRAFFIC=1`. Each one switches auto-update off for all marketplaces unless `FORCE_AUTOUPDATE_PLUGINS=1` is set as well. A missing auto-update toggle under `/plugin` **Marketplaces** points to this cause, since those variables hide it.

4. **The marketplace may have auto-update off.** Check in the order Claude Code does, stopping at the first that applies: `autoUpdate` on the marketplace's `extraKnownMarketplaces` entry in a settings file, `autoUpdate` on its entry in `known_marketplaces.json`, then the marketplace's default. To turn it on, use the toggle, which records `autoUpdate` in `known_marketplaces.json` and mirrors it into `extraKnownMarketplaces` when your user, project, or local settings declare the marketplace there.

5. **The plugin may be excluded.** If its marketplace entry declares a `headersHelper` command, auto-update skips it even when the marketplace itself auto-updates.